**Beginner question: a refused Claude API call gave me `category` and `explanation`. Which goes to the user and which goes in my `switch`?**

Show `explanation` and branch on `category`. Both live in `stop_details`, the object that describes a refusal. The `explanation` text exists for display, so never parse it. The `category` value is the one built for program logic, and your `switch` needs a default case that accepts values you haven't seen before.

Outside of refusals, `stop_details` is `null` for all other stop reasons. The exception is Resumable Messages: once it's turned on, each response carries `stop_details`, and the object's `type` repeats whatever `stop_reason` says. So decide whether a call was refused from `stop_reason: "refusal"`, and read these two fields afterward.